**`client.Skills.Versions.Get` and `client.Skills.Versions.Delete` (Go)**

`client.Skills.Versions.Get` and `client.Skills.Versions.Delete` in the Anthropic Go SDK (anthropic-sdk-go) act on a single version of a skill. Both use the path /v1/skills/{skill_id}/versions/{version}, the first with GET and the second with DELETE. The string that follows the context is the version, not the skill ID. `Get` takes `anthropic.SkillVersionGetParams` and returns `*anthropic.SkillVersion`. `Delete` takes `anthropic.SkillVersionDeleteParams` and returns `*anthropic.DeletedSkillVersion`.

```go
// version is a string; getParams is an anthropic.SkillVersionGetParams;
// deleteParams is an anthropic.SkillVersionDeleteParams
skillVersion, err := client.Skills.Versions.Get(ctx, version, getParams)
deleted, err := client.Skills.Versions.Delete(ctx, version, deleteParams)
```